**Claude model families and their output maximums**

Claude Opus 5.6, 5.5, 5, 4.8, 4.7 and 4.6 each have a maximum output of 128K tokens in the Claude API. The same 128K applies to Claude Fable 5.2, 5.1 and 5, Claude Mythos 5.2, 5.1, 5 and Preview, Claude Sonnet 5.6, 5.5, 5 and 4.6, and Claude Haiku 5.5. Claude Opus 4.5 and Claude Haiku 4.5 stop at 64K. The request's `max_tokens`, which these figures bound, covers thinking and text together.